**Prerequisite missing in initiating-coverage. What's supposed to happen?**

The initiating-coverage skill, Anthropic's five-task equity research workflow in the financial-services GitHub repository, gives Claude a four-step protocol for a failed input check:

```
IF prerequisites are missing:
1. Stop the current task
2. Identify which prerequisite task(s) need to be completed
3. Execute the missing task(s) first
4. Return to current task once prerequisites are met
```

Suppose chart generation (Task 4) is requested and the Task 2 financial model exists but the Task 3 valuation does not. The protocol calls for halting Task 4, naming Task 3 as the gap, completing it, and then coming back to the charts. The skill also requires each task to be explicitly requested by the user, so the missing task is not chained automatically.